Moving a vault credential update from one platform to another changes three things in the sample requests: the address, the authentication method and how the workspace is given. Everything else carries over, including the body `{"display_name": "Example credential", "metadata": {"environment": "production"}}` and the headers `Content-Type: application/json`, `anthropic-version: 2026-10-21` and `anthropic-beta: managed-agents-2026-04-01`. That holds across the Claude API, Claude Platform on AWS and Google Cloud (Anthropic managed) versions of the beta Update a Credential call.